**Q: We access Claude through Microsoft Foundry, and another team goes through Google Cloud. Should we each set up Claude Console credentials?**

Use the credentials of the cloud platform you are calling Claude through. That rule holds for each of these offerings:

- Claude Platform on AWS
- Claude Models on Google Cloud
- Claude in Microsoft Foundry
- Amazon Bedrock, both Claude in Amazon Bedrock (`bedrock-mantle`) and Claude on Amazon Bedrock (`bedrock-runtime`)

Your team therefore authenticates with Foundry's credentials, and the other team with Google Cloud's.

CLI sign-in, Workload Identity Federation, App Attest and Developer API keys are the methods for accounts and organizations in the Claude Console (`platform.claude.com`). They answer the question of how to authenticate when you call the Claude API under such an account.